Every request from a veterinary clinic's scheduling assistant suddenly fails with a 400 error. The developer had just changed two things on the `order_vaccine_stock` tool: it now stays hidden until Claude looks it up, and it also marks the point where the reusable part of the prompt ends.

Those two settings conflict on the Claude API. Hiding a tool for on-demand discovery by the tool search tool is done with `defer_loading: true`. Marking a prompt caching breakpoint is done with `cache_control`. One tool definition can't carry both, and the API rejects such a request with a 400.

The fix is to remove `cache_control` from `order_vaccine_stock` and leave that tool deferred. The breakpoint then goes on a non-deferred tool, meaning one without `defer_loading: true`, such as the clinic's always-loaded `list_appointments` tool.